A Compliance Access Key is the key type for full access to the Compliance API. Full access means the Activity Feed plus chats, files, projects, sessions, users, organization metadata, and organization settings. The key is created in claude.ai, and the people who create it are the primary owner or an organization owner.